Capturing comprehensive customer journey data came first. To do that, the ecommerce company Triple Whale built a consolidated data platform using proprietary pixel technology, then tuned the architecture for AI applications. With that base in place, it developed an AI that later grew into its Claude-powered agent suite. According to Anthropic's case study, the AI was named MOI, which stands for Metrics, Optimization, and Intelligence.